At least 24 hours, if possible, is the review time a prospective trial participant should have with the written informed consent form. The form avoids jargon, is pitched at an 8th grade reading level and is in the person's native language. It is also explained verbally, questions are answered, and voluntariness and withdrawal rights are stressed. All of this happens ahead of study-specific procedures and is led by the principal investigator or a qualified designee who has been trained. Anthropic's clinical-trial-protocol skill (anthropics/healthcare on GitHub) gives these consent procedures for protocol subsection 10.1.